Staying on brand is the reason Anthropic gives for having Claude follow a user's own formatting rules in Microsoft apps. Slide masters, heading styles, numbering, and formula conventions are all inherited by Claude from the user. Edits can stay local too, so that changing a single section leaves everything else undisturbed. This is how templates and formatting are handled in Claude for Microsoft 365.